`crypto-research` is a component of the Blockworks plugin for Claude, and its job is to answer crypto questions with Blockworks data. Its description says to use it when the user asks about a crypto asset, a protocol, an exchange, a fund, a token unlock or a governance proposal. Questions about a market metric are also in scope, and the examples given include price, TVL (total value locked), fees and revenue.